Finding out whether a plugin marketplace would synchronize into claude.ai does not require connecting it or storing it first. For a marketplace kept in a GitHub repository that is public, the Claude API offers a check that does neither of those things:

```
POST /v1/organizations/plugin_marketplaces/validate_repository
```

That check is the Validate Plugin Marketplace Repository endpoint.